A developer at an accounting software startup has the billing service's API key in an environment variable and wants Claude to call that service from Slack. Her draft script sends only the raw key, although the service expects `Authorization: Bearer` followed by the key.

A key sent in an HTTP header is a `bearer` credential in a Claude Tag Bundle. The Claude Tag API (beta, Claude Enterprise organizations only) adds it, here with the Python SDK:

```python
import os
import anthropic

client = anthropic.Anthropic()
secret = os.environ["BILLING_API_KEY"]

credential = client.beta.organization.claude_tag.bundles.credentials.create(
    "capp_011CZkZjLP1cWxj5EtMmdgbq",
    display_name="Billing API",
    allowed_hosts=["billing.example.com"],
    auth={
        "type": "bearer",
        "headers": [{"name": "Authorization", "value": f"Bearer {secret}"}],
    },
)

print(credential.id)
```

The header's `value` must be the whole value, including any scheme such as `Bearer`. The first argument is the Bundle's `capp_` ID, and the Enterprise Admin API key needs the `write:claude_tag` scope.